One boolean, "strict data handling," marks each feature in an open-source wrapper library for Claude. A contributor has added support for letting a quick model ask a smarter one for a plan, noticed that it qualifies for zero data retention, and set the flag to true.

The maintainer should split the flag in two. The feature is the advisor tool, in beta, where an executor model gets strategic guidance from an advisor model through `/v1/messages`. Its two statuses differ:

- Zero data retention: eligible, with restrictions for Covered Models such as Claude Opus 5.6.
- HIPAA: "Not eligible".

The first status has no effect on the second. Anyone using the library for a workload that needs HIPAA eligibility cannot get it from the advisor tool, even when the advisor is Claude Opus 5.5, which is not a Covered Model.